**Do old entries get rewritten when the schema changes?**

They do not. An entry in the beta Access Transparency transparency log (Claude Compliance API) is fixed at the moment it is written, including the byte that identifies its schema. When an organization's log adopts a new schema, only later entries use it, and all of them do, even those whose events carry none of the new optional fields. This lasts until the log adopts another schema. A verifier should expect older and newer formats side by side in one log. The schema in question is called the leaf version, with values such as `0x01` and `0x02`.